When members of an organization ask for a directory connector, the organization needs a way to see those requests and decide on them. On the Claude platform, the beta API covers four actions for this: listing requests, retrieving one, approving one and denying one. To act on a single request, the caller puts its `directory_connector_id` into a path beneath `/v1/organizations/connector_requests`. This group of endpoints is called the Connector Requests API.